The W3C trace context propagator has to be present in an application that wants Claude API spans nested under its own OpenTelemetry spans. The Anthropic SDK relies on the application's propagator to write `traceparent`, the header from which the API reads trace context. If your application uses another propagator, such as B3, add the W3C one as well. The sampled flag inside the header follows your application's sampler.